Suppose a TypeScript Agent SDK application configures an MCP server through `mcpServers` or `setMcpServers()`, and a settings file such as `.mcp.json` or `~/.claude.json` has an entry with the same name. From Claude Code v2.1.257, reconnecting or toggling by that name reaches the application's server rather than the file's. Switching a server off both disconnects it and removes its tools; this is `Query.toggleMcpServer()`, whose required Claude Code version depends on the kind of server. Reconnection is handled by `Query.reconnectMcpServer()`.

```typescript
// q is the Query object returned by query()
await q.toggleMcpServer("my-server", false);
await q.reconnectMcpServer("other-server");
```